# Exercise: from setting keys to variables in self-hosted Claude Managed Agents

Most settings of a self-hosted Claude Managed Agents server have an environment variable. Its name is `CMA_` followed by the key in capitals, with two underscores replacing each dot. A variable overrides the settings file. For each goal, name the setting and its variable.

1. Produce IDs that look like those of the hosted service.
2. Keep serving for a while after a stop signal.
3. Record the error text of failed responses.
4. Change how often a server fetches events for streamed sessions.
5. Grant the servers' role its privileges when another role migrates.
6. Keep decrypting with an old key during rotation.

## Answers

1. `server.id_marker`, `CMA_SERVER__ID_MARKER`. The value `none` gives `sesn_01…`, while the default `local` gives `sesn_local_01…`.
2. `server.shutdown_delay`, `CMA_SERVER__SHUTDOWN_DELAY`. It defaults to `0s` and tops out at `5m`. Readiness answers `not_ready` meanwhile.
3. `logging.errors`, `CMA_LOGGING__ERRORS`. It is `false` by default and covers `4xx` and `5xx` messages, which can quote values that clients sent.
4. `store.event_poll_interval`, `CMA_STORE__EVENT_POLL_INTERVAL`. The default is `25ms`, roughly the longest that another server's event waits to reach a stream.
5. `store.migrate_grant_to`, `CMA_STORE__MIGRATE_GRANT_TO`. It has no default, and each run of `migrate` grants the named role what it needs. Kubernetes uses the chart's `migrate.grantTo` instead.
6. `store.credentials_encryption_keys_retiring`, `CMA_STORE__CREDENTIALS_ENCRYPTION_KEYS_RETIRING`. It has no default, needs `store.credentials_encryption_key`, and blocks startup if placed in the file.

Answers 4 to 6 apply only with `store.backend: postgres`. In the Docker Compose stack, keep ordinary settings in `compose.config.yaml` unless setup instructions call for a variable, because otherwise `docker compose up` can fail and leave the server down.